**Warning administrators that issuers will be replaced**

Approving a trusted issuer from Claude overwrites whichever issuers the customer's workspace trusted before, and the administrator has to be told so on screen. The same screen identifies the workspace by name and explains what gets switched on. Anyone who doesn't administer the workspace is unable to give approval. These four duties define the consent screen that a connector's developer provides for express admin setup, the recommended addition to Enterprise Managed Auth on Claude's Team and Enterprise plans.